A REST-only meeting link flow is appropriate for Claude to switch to only when the user explicitly asks for meeting resource management or browser `join_url` links. If the user instead wants meetings embedded or joined within their own app's interface, the work belongs to the Zoom Meeting SDK. The Zoom plugin's `build-zoom-meeting-sdk-app` skill, in Anthropic's knowledge-work-plugins repository, sets out this rule under the heading "Hard Routing Guardrail (Read First)".